System prompts, the plain strings that give Claude guidance on how to respond in the Claude API, are essential for creating AI applications that behave consistently and appropriately for their intended purpose. They transform generic AI responses into specialized, role-appropriate interactions. A math tutoring application shows the effect: its system prompt leads Claude to ask guiding questions rather than deliver a full solution at once.